**The `Offending <type> key in <file>:<line>` line**

`Offending <type> key in <file>:<line>` appears in the warning that terminal `ssh` prints when a host key has changed, and it locates the saved key to delete. You can meet it while checking a host key that Claude Desktop refused. First compare the warning's fingerprint with that machine's own, and don't connect if they differ or if you can't check. Only after a match should you open the named file in a text editor, delete the named line, and run `ssh` again.